**Worked example: a launch week in a campaign channel with Claude Tag**

Priya, a product marketer, opens her team's campaign channel in Slack on Thursday of launch week. Decisions, status updates and copy changes have piled up faster than she can read them. She uses Claude Tag, tagging `@Claude` in the channel where the launch is being discussed:

```text
@Claude catch me up on this channel since Monday: what got decided, what's still open, and anything waiting on marketing.
```

Claude posts progress in the thread of her message, and the recap lands in that same thread. The words "since Monday" set a time window. They bound the recap, so it returns in a shape Priya can check.

Later that day, a separate thread settles what the announcement should say. Priya asks for the draft inside that thread:

```text
@Claude turn this thread into an announcement draft I can send to the customer list. Keep it under 200 words and match the messaging doc linked above.
```

Her message names three things: the format (an announcement for the customer list), the length (under 200 words) and the source the draft should match (the messaging doc). Had she needed a decision doc or a status memo, the same prompt shape would have produced it.

Priya did not have to ask an admin for a CRM or data warehouse connection first. In Claude Tag, recaps and drafts work on Slack content alone and need no connection, and the same holds for brand voice rules.